Screens in an airport lounge are going to show a short travel fact each hour, and the developer needs to see one question reach Claude from Python before building the schedule around it.

The call for this in the Anthropic Python SDK is `client.messages.create`. It takes a `model`, a `max_tokens` value and a `messages` list. Every entry in `messages` is a dictionary with two keys: `role`, which says who is speaking, and `content`, which holds what is said. A single question is one entry whose role is `"user"`:

```python
import anthropic

client = anthropic.Anthropic()
response = client.messages.create(
    model="claude-opus-5-6",
    max_tokens=16000,
    messages=[{"role": "user", "content": "What is the capital of France?"}],
)
for block in response.content:
    if block.type == "text":
        print(block.text)
```

The answer arrives in `response.content`, a list of block objects, so the loop checks each block's `type` before printing its text.